Among should-trigger eval queries, the prompts an Agent Skill is expected to activate on, the most useful are those where the skill would help but the connection isn't obvious from the query alone. In these cases the wording of the skill's `description` makes the difference. By contrast, if a query already asks for exactly what the skill does, any reasonable description would trigger.